**`IZoomVideoSDKCanvas` and neighboring classes**

`IZoomVideoSDKCanvas` is the video/share canvas of the Zoom Video SDK for Windows. The API reference in the partner-built Zoom plugin, in Anthropic's knowledge-work-plugins repository, places it under "Canvas & Actions" with two other classes. `IZoomVideoSDKShareAction` is a share action, and `IMonitorListBuilder` is a monitor list builder. `IVideoSDKVector`, the SDK's vector collection, is listed separately as the only entry under "Utilities". A canvas is obtained from a user object (`user` here):

```cpp
IZoomVideoSDKCanvas* canvas = user->GetVideoCanvas();
```